**Keeping context between quarterly competitive teardowns**

Teams that redo their competitive teardown each quarter want the list of competitors, the instructions given to Claude and the memory to stay with the work. Claude Cowork supports this: take the folder that holds the teardown files, such as the product overview and positioning one-pager, and create a project from it.